A person who asks Claude a question will occasionally receive an answer that is wrong or that gives a misleading impression. Claude produces such answers in the course of trying to be helpful, and they may still look correct on the page. The name for this behavior is "hallucinating" information, and Anthropic attributes it to current limitations of frontier Generative AI models like Claude.